**The role you want to skip isn't in the list**

An engineer maintaining internal tools for a regional brewery wants the two people who test its prompt-screening server to chat with Claude unscreened. He searches the role picker for **User** and finds nothing.

The brewery uses Inference hooks, the Claude Enterprise feature that asks an organization's AI security server to allow or deny prompts and tool calls. Its exclusion list offers only custom roles that the organization created; built-in roles never appear.

He should turn on **Limit by role** under **Who is inspected** and choose a custom role in the selector labeled **Select roles to exclude**, which takes identity management permission. **Manage roles** opens the roles admin page, where he controls who holds it. Holding the role isn't enough: each tester must also be set to **Custom roles** to be left out. The exclusion covers their interactive sessions.